**`stop_reason == "compaction"` has a blind spot**

`stop_reason == "compaction"` looks like a natural test for threshold compaction, the Claude API's beta feature that summarizes context at a token threshold. It fails when the summary was blocked, since `stop_reason` is `"refusal"` in that case. Scanning `response.content` for the block itself catches both situations, as in this Python code:

```python
compaction_block = next(
    (block for block in response.content if block.type == "compaction"), None
)
```

A result other than `None` shows that the response holds a compaction block, whatever the stop reason says.